No special reply path is needed when a sub-agent in a Claude Managed Agents multiagent session calls a custom tool. According to the "Ship Your First Managed Agent" workshop notes, the call shows up on the session stream carrying a `session_thread_id` value and gets the same handling as every other custom tool call. In that workshop, the custom tools run on the participant's own machine, inside the function `handle_tool()`.